**`trigger` on `SDKConversationResetMessage` (TypeScript Agent SDK)**

`trigger` is an optional field of `SDKConversationResetMessage`, the Claude Agent SDK message sent when a conversation is replaced without ending the session. It says what discarded the conversation, has four declared values, and requires Claude Code v2.1.281 or later. Reset your transcript on every `conversation_reset` message, including one where `trigger` is absent or carries a value you don't recognize.

```typescript
trigger?: "clear" | "plan_mode_exit" | "fresh_session" | "onboarding";
```